A revenue operations analyst at a medical equipment distributor has been told to check whether the company qualifies to use its Salesforce data directly in Claude. The company already has a paid Claude plan, and he wants to know what else to confirm before anyone fills out a form.

The item to verify is the Salesforce edition. Salesforce in Claude, the plugin built by Salesforce that brings Salesforce data and workflows into Claude, is in beta, and an organization must have access to the latest Sales Cloud enterprise edition to be eligible. If the distributor has that access, an admin on its Salesforce account can request the plugin through AgentExchange. Eligibility is not the same as acceptance: the beta covers all paid Claude plans, but only for organizations Salesforce approves through its beta sign-up.